**Reveal Tunnel Token with curl**

Reveal Tunnel Token, an endpoint of the Claude API's Tunnels API, can be called from curl as a POST with an empty body, marked by `Content-Length: 0`. `$TUNNEL_ID` holds the tunnel's `tnl_...` ID, and `$ANTHROPIC_API_KEY` is sent as a bearer token.

```bash
curl https://api.anthropic.com/v1/tunnels/$TUNNEL_ID/reveal_token \
    -X POST \
    -H 'Content-Length: 0' \
    -H 'anthropic-version: 2026-10-21' \
    -H 'anthropic-beta: mcp-tunnels-2026-06-22' \
    -H "Authorization: Bearer $ANTHROPIC_API_KEY"
```

The response contains the tunnel's connector token, which is a credential. The beta header is required because the Tunnels API is in research preview, and the API may change without a deprecation period.